**Keeping Claude Code cloud session startup fast**

Slow starts and slow resumes in Claude Code cloud sessions can come from install work that repeats every time. Work done by an environment's setup script benefits from environment caching, where Anthropic snapshots the filesystem and starts later sessions from it. Work done by a SessionStart hook gets no such shortcut, since the hook fires at every start and every resume. The remedy is a hook script that avoids redoing completed steps. A command like this one already behaves that way, because pip skips requirements that are satisfied:

```bash
pip install -r requirements.txt
```